**The speed-to-lead gotchas file**

`small-business/skills/speed-to-lead/reference/gotchas.md` is a reference file for the speed-to-lead skill in Anthropic's Small Business plugin, kept in the GitHub repository anthropics/knowledge-work-plugins. It lists failure modes in handling sales inquiries that, in its words, "cost real leads or real reputation." Each entry explains why the mistake matters and contrasts a bad approach with a good one. The file gives its own reason for existing: "This skill acts fast and unattended, so its mistakes reach people before anyone can catch them."